**Claude's memory focuses on work**

Claude's memory is designed to concentrate on work-related topics, with the aim of making Claude a more effective collaborator. This affects memory imports from other AI providers: personal details that have nothing to do with work may not be retained, even when they were included in the pasted export. A user who wants a specific piece of information kept can add it to Claude's memory manually through Settings.